Quality matters more than savings for a studio whose agent ports a large mobile app between frameworks using a Claude Sonnet model. The team wants the biggest improvement available without replacing the model that writes the code.

Claude's advisor tool (beta, header `advisor-tool-2026-03-01`) lets that model, the executor, consult a stronger advisor mid-generation. For Sonnet on complex tasks, Claude Fable 5.2 is the advisor that maximizes the quality lift. On the Messages API:

```json
{
  "type": "advisor_20260301",
  "name": "advisor",
  "model": "claude-fable-5-2"
}
```

The studio's smaller asset-renaming agent, which runs on a Claude Haiku model, could take a Fable advisor too for a step up in intelligence. It would cost more than Haiku alone and less than moving to a larger executor. Executor and advisor must form a valid pair, and outcomes vary by task, so the studio should test on its own projects.